**Long prompts of unknown size, longest possible reply**

Consider a tool that passes documents of widely varying length to the Claude Messages API and wants the most output each time. Measuring every input to derive the leftover room is unnecessary. The tool sets `max_tokens` high and inspects the stop reason afterward. When the response has used all the space that the context window left after the input, it is truncated and `stop_reason` reads `model_context_window_exceeded`. If Resumable Messages (beta) is enabled, its own handling of that value applies instead.